Oluwaseun maintains a build machine where Claude Code was installed a while ago and customized by a colleague who has since moved teams. One morning its requests start failing with this error:

```
API Error: 400 Invalid effort level
```

The effort level is the Claude Code setting chosen with `/effort` or `--effort`, and this error has a two-stage fix. Oluwaseun first updates Claude Code to v2.1.314 or later and restarts it.

If requests still fail after the update and restart, the next place to look is `CLAUDE_CODE_EXTRA_BODY`. He checks its value for an `output_config.effort` key and removes that key if one is there.

This error differs from the message `Your organization limits effort for <model>`. That one signals an admin-set cap and is resolved by asking an organization admin to raise the limit and then restarting.